`Anthropic::BetaRefusalFallbackMiddleware.new([{model: ...}])` builds the middleware through which the Anthropic Ruby SDK retries refused Claude requests. Its argument is an array of hashes naming the fallback model, and the value of `model:` must be the model ID that the provider itself uses. The object is installed at client creation, inside the `middleware:` array. It is intended for providers that lack server-side refusal fallback support, and it works with `client.beta.messages` calls.

```ruby
fallback = Anthropic::BetaRefusalFallbackMiddleware.new([{model: provider_model_id}])
client = Anthropic::Client.new(middleware: [fallback])
```